**I'm writing a response parser. What does the Claude API send back after a connector request block is deleted successfully?**

A successful `DELETE /v1/organizations/connector_request_blocks/{directory_connector_id}` returns HTTP 200 and a `BetaDeletedConnectorRequestBlock` object with two fields:

```json
{
  "directory_connector_id": "directory_connector_id",
  "type": "connector_request_block_deleted"
}
```

The `type` field names the object type and is always `"connector_request_block_deleted"`. The `directory_connector_id` field is a string that identifies the directory connector whose block was removed. The value above is a placeholder, and a real one starts with `mcpd_`. This endpoint lifts an organization's block so members can request the connector again, and it belongs to the beta Connectors API for Claude Enterprise organizations.